# Two layers of outbound control in an MCP tunnel

On Kubernetes, the Claude Enterprise MCP tunnel stack can restrict outbound connections at two levels: inside the proxy, and in the cluster network.

## The proxy layer

`mcp-proxy` checks an MCP server's address against `upstream.allowed_ips`. This IP validation is how the proxy defends against server-side request forgery. The default list holds three IPv4 ranges: `10.0.0.0/8`, `172.16.0.0/12` and `192.168.0.0/16`. An address that is refused appears in the log as `IP validation failed`. Such an address should be allowed only when it's legitimate, for example when it belongs to a Kubernetes Service range outside RFC 1918. Allowing `0.0.0.0/0` or using `disable_ip_validation` removes the protection.

## The network layer

The Helm value `networkPolicy.egress.enabled: true` limits egress from the tunnel pods. It depends on the cluster: without a network plugin that enforces NetworkPolicy, the policy has no effect. While `networkPolicy.egress.mcpServers` is empty, every pod in the release's namespace is allowed.

## A shared trap

In both layers, a first entry cancels a default. A custom `allowed_ips` list replaces all three private ranges, so the ones that other servers still use must be written back in. The first `mcpServers` entry ends the allowance for the namespace, so each routed server must be listed, including servers in that same namespace.

## The chart's other pods

Where the cluster denies egress by default, the operator also writes rules for two other kinds of pod, selected by the `app.kubernetes.io/component` label. Pods labeled `cert-renew` need DNS and the Kubernetes API server. Pods labeled `setup` need those two, and also either `api.anthropic.com` on port 443 or the forward proxy.